If Claude needs a website that wasn't on its list, wants to depart from the agreed approach, or is about to download a file or enter sensitive information into a page, it asks the user first. Outside such cases it proceeds on its own within the outlined parameters. This is how Claude in Chrome behaves after the user clicks "Approve plan" in the classic side panel under the "Manually approve" permission mode.